**Asking a person before a custom tool runs (Python)**

Some custom tool calls in Claude Managed Agents (beta) may run at once, others need approval, and denied ones get the server's own answer. This Python loop tells them apart through `event.evaluated_permission`, using your own `call_tool` and `approved_by_user`:

```python
with client.beta.sessions.events.stream(session.id) as stream:
    for event in stream:
        if event.type == "agent.custom_tool_use":
            run = event.evaluated_permission == "allow"
            if event.evaluated_permission == "ask":
                run = approved_by_user(event.name, event.input)
                client.beta.sessions.events.send(session.id, events=[{
                    "type": "user.tool_confirmation",
                    "tool_use_id": event.id,
                    "result": "allow" if run else "deny",
                }])
            if run:
                client.beta.sessions.events.send(session.id, events=[{
                    "type": "user.custom_tool_result",
                    "custom_tool_use_id": event.id,
                    "content": [{"type": "text", "text": call_tool(event.name, event.input)}],
                }])
        elif event.type == "session.status_idle" and event.stop_reason.type != "requires_action":
            break
```

It has gaps. It executes the tool even when an interrupt or another client's denial closed the call during approval, leaves built-in and MCP tool confirmations unanswered, and can't recover from restarts or lost streams. The Python, TypeScript and Go SDK tool runners reconnect for you.